The reference custom tool loop for Claude Managed Agents (TypeScript SDK, beta sessions API) has a security pitfall that follows from its approval rule. It takes a call's first processed `user.tool_confirmation` event as the decision, whoever the sender is. A script able to use an API key, a Claude API access token or a self-hosted worker's cloud credentials can thus approve its own tool call. Keep those credentials out of the script's reach.